**Python's `logging` module on a stdio MCP server**

Python's `logging` module is the way to record what a tool is doing on an MCP server that runs over stdio (standard input and output), which is how `mcp.run()` in the MCP Python SDK starts it. The module writes each line right away to standard error, a separate output that apps can show as the server's log. Avoid `print()`: it writes to standard output, where only MCP messages can go.

```python
import logging

logger = logging.getLogger(__name__)

# Inside a tool:
logger.info("Searching rooms")  # goes to standard error right away
```